The Security Interest Group, reached in the `#security-ig` channel, takes Model Context Protocol (MCP) security questions that are not themselves a vulnerability report. One example is asking which repository a report should be filed against. An actual vulnerability does not go there: it is reported through a private advisory on the affected repository.